Microsoft 365 is an included MCP server in two connector categories of Anthropic's Operations plugin (knowledge-work-plugins repository). For mail, it sits beside Gmail, and the plugin's connector table names no alternatives beyond those two. For office software, it is the sole included server, while Google Workspace appears as another option. The placeholders that plugin files use for these categories are `~~email` and `~~office suite`.